Secrets can end up in the summary that the Claude API returns when compaction, a beta feature enabled with `compact-2026-01-12`, is in use. For that reason, an application that displays or logs response content should leave the summary out of both. In the Anthropic Go SDK, the block to skip has the type `anthropic.BetaCompactionBlock`:

```go
for _, block := range resp.Content {
    if _, ok := block.AsAny().(anthropic.BetaCompactionBlock); ok {
        continue // keep the summary out of display and logs
    }
    // handle other blocks
}
```